Amara's embedded firmware repository holds two instruction files: an `AGENTS.md` shared with other coding agents and a `CLAUDE.md` with extra notes. Claude Code reads only the second, so she has been copying paragraphs from one to the other by hand.

That is the default when both exist, and the **Project instructions** setting in Claude Code changes it. The setting decides which instruction files load. It can make Claude always read both files, read only `CLAUDE.md`, or read only the organization's managed instructions.

Amara types `/config` in a terminal session to open the settings panel, then changes **Project instructions** from the default `claude-md-or-agents-md` to `claude-md-and-agents-md`, which reads both together. Direct reading of `AGENTS.md` requires Claude Code v2.1.277 or later, and in sessions where Claude can't read it, she imports it from `CLAUDE.md` instead.